Each lesson with a piano-practice companion starts with the student retyping which pieces they are learning. The app's developer has patched this by gluing a hand-kept notes string onto every prompt and wants something that Claude can use as a tool instead.

The memory tool on the Claude API suits the case. In the C# SDK its class is `MemoryTool20250818`, which is wrapped in a `ToolUnion` and placed in the request's `Tools` list:

```csharp
using Anthropic;
using Anthropic.Models.Messages;

AnthropicClient client = new();

var message = await client.Messages.Create(new MessageCreateParams
{
    Model = "claude-opus-5-6",
    MaxTokens = 1024,
    Tools = [new ToolUnion(new MemoryTool20250818())],
    Messages = [ new UserMessageParam { Content = "What should I practise today?" } ],
});
```

The memory tool is non-beta. The call therefore stays on `client.Messages.*` and uses the `MessageCreateParams` from `Anthropic.Models.Messages`, with no switch to the beta client path.